Not every failure seen while checking an MCP tunnel's forward proxy in Claude Enterprise originates on your network; a brief one can come from Anthropic deploying at that moment. Run the tunnel client's `doctor` command once more to find out. Should it fail twice, go over the proxy address and settings, and match the message against the Tunnel client errors list. This sequence applies whenever an `auth` line begins with `FAIL`.